Raising effort to `high`, `xhigh`, or `max` makes it more likely that a Claude response consumes its entire output limit. Under adaptive thinking, Claude picks the length of its reasoning for each request, and higher effort levels make it think more readily and more deeply; at `max`, the output limit is the only cap on length. The Messages API parameter to set generously in this situation is `max_tokens`.